**File transfers for Claude connectors**

File transfers let a tool on a remote MCP server, connected to Claude as a connector, exchange files with Claude in two directions. In an upload, the tool receives a user's file from Claude. In a download, the tool returns a file to Claude. If a user asks Claude to save a PDF to a folder in the developer's product, the tool gets that PDF as an upload. If the user wants an export from the product, the tool sends it back as a download. The feature depends on an experimental MCP extension.